**`shell: bash` in a Claude Code skill when bash is missing**

`shell: bash` in a Claude Code skill's frontmatter makes bash a requirement for the skill's injected commands, the `` !`<command>` `` placeholders that run before Claude gets the content.

```yaml
shell: bash
```

Where bash isn't available, as on Windows without Git Bash, the invocation fails before any of those commands run. Claude Code shows this message, with the skill's name in place of `<name>`:

```text
Skill <name> requires bash (`shell: bash` in frontmatter) but Git Bash was not found
```